A team building a code review assistant adds a spending cap when creating a session and gets a 400 error saying no list price is available for the model. The main agent's model is priced publicly, so the message looks wrong to them.

A session budget in Claude Managed Agents (beta) can track only consumption the platform is able to price at public list rates. Creating a budgeted session is therefore rejected if a model with no public list price appears in any of three places:

- the session's own agent;
- any agent in the `predefined_agents` list of `subagents` or `workflows`;
- the advisor set in the agent's multiagent configuration.

Since their main agent passes, the team should inspect the models of the listed helper agents and the advisor. For the budgeted create to clear this check, every one of them needs a public list price.